An internal admin dashboard written in C# prints an inventory of Claude models each night. Its developer loops over `page.Items` after listing models through the Claude API, and a colleague asks whether that loop is guaranteed to see the whole list.

It is not. In the Anthropic C# SDK, a list call returns a page object such as `ModelListPage`, and its `Items` property holds just one page of results. Anything on later pages is missed by that loop. Calling `Paginate()` on the page object covers every page, and it is consumed with `await foreach`:

```csharp
using System;
using Anthropic;

AnthropicClient client = new();

var page = await client.Models.List();
await foreach (var m in page.Paginate())
{
    Console.WriteLine(m);
}
```

The first `await` is still required, because `client.Models.List()` returns a `Task<ModelListPage>` that cannot itself be used with `await foreach`.